**Unified or earlier HIPAA configuration: the app looks the same**

An administrator who wants to know whether an organization has the unified HIPAA configuration or the earlier (local mode) one can't settle the question from the indicator in Claude Desktop's account menu. A member under the earlier configuration, which covers local Claude Code and Cowork sessions, sees exactly the same wording as a member under the unified one on a Claude Enterprise plan. That shared wording is the **HIPAA configured** label, and it is no proof of the unified configuration.